**From a topic to a meeting's assets with Zoom MCP**

Someone who remembers a topic, such as a Q4 planning discussion, but not the meeting's identifier can reach its assets in two tool calls. The topic goes into `q` and the dates into `from` and `to` of `search_meetings`; after a meeting is picked from the results, its ID or UUID goes into `meetingId` of `get_meeting_assets`. The Zoom plugin's `zoom-mcp` skill (Anthropic's knowledge-work-plugins repository) titles this sequence "Search meeting content, then retrieve assets".

```text
search_meetings
  q: "Q4 planning discussion"
  from: "2026-03-01"
  to: "2026-03-06"
→ choose a returned meeting
→ get_meeting_assets  meetingId: "MEETING_ID_OR_UUID"
```